**Does Claude Tag do more for a senior engineer than for a new hire in the same channel?**

*My teammate has far wider permissions in our tools than I do. Should she be the one tagging Claude?*

For the channel's shared work, it makes no difference who asks. Claude Tag, Claude working in your Slack channels, uses its own accounts, and the channel's own connections give everyone in that channel the same capability. You and your teammate reach the same tools through them.

One addition applies. A member's own connectors can additionally serve that member's own task, with their approval. If your teammate approves the use of her connectors for a request of hers, that request can draw on them, while the channel's connections remain the same for everybody.